For organic fediverse posting with Claude, one option in the Claude marketplace is a bundle of 12 practical Agent Skills built around Mastodon. The developer behind the bundle is Automations.app, and the plugin carries the developer's name in its title: Mastodon Posts Skills - Automations.app. Among the 12 are skills for drafting polls, replies and hashtag plans.